**I assumed that storing a prompt in Claude's cache costs the same as sending normal input, and that reads get one standard discount. Is that right?**

Neither part holds. On the Claude API, writing to the prompt cache costs more than ordinary input: a 5-minute write bills at 1.25x the input price, and a 1-hour write bills at 2x.

Reads have no single discount, because the cache-read multiplier differs by model. On Claude Opus 5.5 (`claude-opus-5-5`) it is 0.05x the input price. With that model's list prices of $4.00 per million input tokens and $20.00 per million output tokens, a cache read comes to $0.20 per million tokens. For any other model, look up its own cache-read price instead of reusing the Opus 5.5 figure.